**Making a self-hosted Claude Managed Agents server accept identity provider tokens**

For tokens from an identity provider to work on a self-hosted Claude Managed Agents server, both sides need to know about each other. The provider learns about the server when you register it as an API, for example as `api://cma-server`, the identifier that clients then request tokens for. The server learns about the provider from its settings file, followed by a restart of your servers. The place to list the provider in that file is `auth.issuers`.